**Is there a way to restrict my agent's fetching by where a link came from, instead of by domain?**

Yes. The `web_fetch` override for a Managed Agents agent has an optional `url_sources` object that determines which sources supply URLs the tool may fetch. If you omit it, every source is allowed. Its keys are `client_tool_results` for custom tools' results, `server_tool_results` for results of `web_search` and `web_fetch`, and `user_input` for URLs in the text of user messages.

This override stops links in user messages from being fetched:

```json
{"name": "web_fetch", "url_sources": {"user_input": "none"}}
```

It goes in the `configs` array of the `agent_toolset_20260401` entry, sent to the Claude API's Create Agent endpoint (`POST /v1/agents`). That endpoint is in beta and requires the header value `managed-agents-2026-04-01` in `anthropic-beta`.